Something has gone wrong with a Model Context Protocol (MCP) server or integration, and you need a starting point. Read what the server has logged, and exercise the server in the interactive testing UI known as MCP Inspector. Look over the configuration as well, and confirm that the environment is correct. These four actions are the recommended first steps when getting help with an MCP issue.